The `IP validation failed` entry in the proxy log of a Claude Enterprise MCP tunnel reports a refused destination: the MCP server's address falls outside every range that the proxy is allowed to connect to.

```
IP validation failed
```

Out of the box, the allowed set contains only the RFC 1918 private ranges. When the server's address is elsewhere, you can allow another address range so that the proxy will connect to it.